**Sending a background task to Claude Code on the web**

Handing work off to Claude Code on the web as a background task takes one character: the user starts the message with `&`. This ability first appeared in version 2.0.45 of Claude Code, Anthropic's agentic coding tool. Users of Microsoft Foundry gained something in that version too, since it was the one that introduced Foundry support.